A manufacturer runs its issue tracker and wiki on its own servers rather than in Atlassian's cloud. The infrastructure lead wants Claude to reach them from team channels and wonders if the ready-made option in the settings will do.

It won't. Atlassian Data Center, the self-hosted product, isn't covered by the Claude Tag **Jira & Confluence** entry, because Data Center authenticates with a personal access token sent as a Bearer header. A Claude Tag custom connector fits instead, since it handles setups the entry doesn't cover. He adds the Data Center instance as a custom connector, chooses the **Bearer** credential type, and enters the instance's hostname under **Allowed websites**. One condition needs checking first: in an Anthropic-hosted environment, the instance must be reachable from the public internet.